Hana joined a data science group late in October and has barely used Claude Code, yet her request is refused:

```text
This request exceeds your group's budget. Ask your organization's admins to raise it, or try again after it resets on November 1 at 00:00 UTC.
```

Her light usage doesn't contradict the message. It comes from the Claude apps gateway that her organization connects through, and it means that her group's pooled budget is used up. It is a separate message from `spend limit reached`, which the gateway shows when a user reaches a spend cap. The text names her two options. Hana can ask her organization's admins to raise the group's budget, or she can try again after the reset that the message names, which in her case is November 1 at 00:00 UTC.